**`loadTimeoutMs` (TypeScript Agent SDK, alpha)**

`loadTimeoutMs` is an alpha `query()` option in the TypeScript Agent SDK, a number in milliseconds that defaults to `60000`. It limits each `sessionStore.load()` call and each `sessionStore.listSubkeys()` call made during resume materialization. The `sessionStore` option mirrors session transcripts to an external backend, and when its adapter fails to settle within the window, the query fails rather than hanging. Without `sessionStore`, the option is ignored. In the example, `store` is a `SessionStore` and `sessionId` is the session to resume.

```typescript
const options = { resume: sessionId, sessionStore: store, loadTimeoutMs: 30000 };
```